A chart and its caption can come back together from a single Model Context Protocol (MCP) tool call. With Claude's MCP connector in the Messages API and the beta header `mcp-client-2026-11-21`, the caption "Revenue by quarter" is a `text` block, and the chart follows as base64 data:

```json
{
  "type": "image",
  "source": {
    "type": "base64",
    "media_type": "image/png",
    "data": "iVBORw0KGgoAAAANSUhEUgAA..."
  }
}
```

Both sit in one `content` array, next to `type`, `tool_use_id` and `is_error`, inside an `mcp_tool_result` block.